A research software engineer wrote a few paragraphs of instructions beneath the options in her Claude Code plugin's configuration file. Her script needs those paragraphs alone, with none of the key-value lines above them.

In a `.claude/plugin-name.local.md` settings file, the options are YAML frontmatter between two `---` lines, and the text after the second `---` is the markdown body. The plugin-settings skill in Anthropic's plugin-dev toolkit extracts the body with `awk`:

```bash
BODY=$(awk '/^---$/{i++; next} i>=2' "$FILE")
```

Each time `awk` meets a line that is exactly `---`, it adds one to the counter `i` and skips to the next line. Other lines print only once `i` has reached 2, which happens after the closing marker. `$FILE` is the path of the settings file, and `BODY` receives everything after the frontmatter, such as her instructions.